A quality assurance specialist is reviewing an AI system meant for regulated drug development. He has two questions: how much proof is enough that it works, and what its activity history must show.

Anthropic's Enterprise AI Transformation Guide for Life Sciences addresses both under Good Practice (GxP) and 21 CFR Part 11, the rule it cites for electronic records and signatures. On the first question, it calls for validation appropriate to the system's risk, with documented evidence that the system does what it is intended to do. On the second, it calls for audit trails that are tamper-evident, attributable and readily searchable, showing who did what and when.

The specialist would match the validation to the system's risk, check that the evidence is written down, and test the audit trail against those three properties.